`AccessToken::new(secret)` wraps a token string in the type that the Anthropic Rust SDK (beta) expects from a custom credentials function, the async function passed to `ClientBuilder`'s `credentials()`. The type's full path is `anthropic::credentials::AccessToken`. A lifetime is optional and is attached with `expires_in()`. Here `token` is an `oauth2` token response:

```rust
let access_token = AccessToken::new(token.access_token().secret());
anyhow::Ok(match token.expires_in() {
    Some(lifetime) => access_token.expires_in(lifetime),
    None => access_token,
})
```